The clean agent performs adversarial validation in Stage 1 (Default Attack Surface Reduction) of the Claude Security plugin's attack-surface-analysis skill. Every proven candidate goes to it, and so does every gate's claim of zero behavior change. It receives the claim and its coordinates, never Claude's trace, notes or reasoning. For a gate's claim it also gets the gate patch and `regression.patch`, the regression suite, and a claim that speaks of every gate comes with every gate's patch. Claude finishes `regression.patch` before sending a gate's claim; if it changes afterwards, the report says what changed.